A vendor sells meeting-notes software to customers who reach Claude through different clouds. The team wants summaries to finish generating sooner and needs to know where the quicker output option exists before promising it to anyone.

Fast mode, which raises output tokens per second by up to 2.5x at premium pricing, is supported on four platforms: the Claude API, Claude Models on Google Cloud (Anthropic managed), Claude Models on Google Cloud (Google managed), and Microsoft Foundry. Platform support does not settle the question alone, since the status of fast mode depends on the model. Some models additionally require the `fast-mode-2026-02-01` beta header in Messages API requests. For each customer, the vendor picks a model that has fast mode on that platform and checks whether the header is needed. Microsoft Foundry differs in one way: it uses model IDs ending in `-fast`, and requests leave out `speed`.